**Keeping inline MCP servers in explicitly passed agent definitions**

An agent definition handed to Claude Code explicitly, either with `--agents` or with the SDK `agents` option, can declare its own inline `mcpServers`. One flag used to strip those entries, and release 2.1.153 stopped it from doing so. From that release, subagent MCP servers that are blocked also produce a warning the user can see. The flag whose stripping behavior ended is `--strict-mcp-config`.